**Q: I'm an Admin in the Claude Console, so I should see my connector and its Test sign-in button, right? I don't.**

Console Admin alone isn't enough. To test connector sign-up in the Sign in with Claude beta, one Claude account needs both Console Admin and a role that manages the listing in the claude.ai organization that owns it. On a Team or Enterprise plan, use an Owner or Primary owner.

If the roles are right, check the listing. The connector can be missing or lack a test button when:

* The listing isn't published, isn't **Verified**, or has more than one server address.
* Its **Authentication requirement** isn't **Always required**.
* The connector displays a form in Claude before it connects.